**Q: Claude Code says my MCP server already exists when I try to add it. Then `remove` complained about `exists in multiple scopes`. How do I get out of this loop?**

The first error means that a server with that name is already registered at the same scope, the level where a server is configured (local, project or user). Either choose a different name or remove the existing entry first:

```bash
claude mcp remove claude-code-docs
```

The second message appears when the name is present at more than one scope, so you need to say which copy to delete. Pass `--scope` to pick it:

```bash
claude mcp remove claude-code-docs --scope local
```

Once the copy at your target scope is gone, run `claude mcp add` again.